**Q: What are my options for restricting what customers see from Claude, and can I stack them on one call for extra safety?**

Claude Platform has two output guardrails for a non-promptable offering, meaning one whose product enforces limits on what end customers can send or see.

1. **Structured outputs** let you return your own data in place of free text. Claude returns values such as product IDs, and your code looks them up.
2. **Citations** suit products that reply in sentences. Claude answers only from your own content, and you check each reply against that content before displaying it.

Stacking them on one call isn't possible, because citations and structured outputs can't be combined in one request. Choose for each request according to whether customers should see looked-up data or sentences.